**Q: I just started using Claude and I keep seeing usage described in "tokens." I assumed I was being counted per message or per word. What's actually being measured?**

Claude usage is measured in tokens. A token is a chunk of text, typically a word or part of a word, paired with a numerical ID, and it is the unit a language model actually processes. That unit matters in two places. It affects how quickly you hit a rate limit, and it affects what your API bill looks like. Because a token isn't the same thing as a word or a message, some inputs cost more than others. Learning to predict roughly how many tokens a piece of text will use helps you anticipate both your limits and your costs.